The Saily MCP server supports OAuth 2.1 with PKCE (Proof Key for Code Exchange) for authentication, according to Saily's listing in the Claude marketplace. Saily is an eSIM store with mobile data plans for travel across 190+ countries, and this server is what lets AI agents browse those plans, compare them, and help users buy them.